A rejected call to the Claude Compliance API can reveal which scopes a key holds. When the request goes beyond what the key permits, the error text lists the key's scopes after `Got:` and the scopes the endpoint accepts after `Needed one of:`, as in this fragment:

```
Got: ['read:compliance_activities'] Needed one of: ['read:compliance_user_data', 'read:org_audit']
```

On the delete endpoints, the second label reads `Needed: [...]`. The response has status 403 and error type `permission_error`, and its message opens with `Missing required scopes.`